**Does `usage.speed` describe the model that finished my stream?**

*We store `usage.speed`, `usage.inference_geo` and the model name per response. Some streams switch models midway.*

After a mid-stream switch, it doesn't. In the Claude API's server-side fallback beta (header `server-side-fallback-2026-07-01`), `usage.service_tier`, `usage.inference_geo` and `usage.speed` are all taken from `message_start`. They describe the attempt that opened the stream, which is the requested model's attempt when the refusal came partway through.

The model named in `message_start` has the same limitation, so don't store it as the author. Two places give you the model that answered: `to.model` on the last `fallback` block (the block marking a handover), or the `fallback_message` entry in the final `message_delta`.